**Q: I've used Deepgram for ages and my key is fine, but the transcription step in the Claude Cookbook notebook keeps throwing an error. What should I check first?**

For people who already use Deepgram, the Claude Cookbook's Deepgram notebook (Python, published April 10, 2024) names two fixes as the most common for errors in the transcription cell. The first is updating your installation of the `deepgram-sdk` package. The notebook's own dependency step contains the command for it:

```python
%pip install deepgram-sdk --upgrade
```

The second is checking how many credits you have left in your Deepgram account. Both fixes concern the Deepgram side of the pipeline, because that cell downloads the audio and sends it to Deepgram. Claude is only called in the later step that turns the transcript into interview questions.